**How to prepare an scvi-tools bug report**

When a problem with scvi-tools survives ordinary debugging, the troubleshooting guide in Anthropic's bio-research plugin describes what to collect and where to take it. The steps below follow that guidance.

First, record the environment. The guide supplies a short script that prints the versions of scvi-tools and three libraries it works alongside, scanpy, anndata and torch:

```python
import scvi
import scanpy as sc
import anndata
import torch

print(f"scvi-tools: {scvi.__version__}")
print(f"scanpy: {sc.__version__}")
print(f"anndata: {anndata.__version__}")
print(f"torch: {torch.__version__}")
```

Second, assemble the four things that the guide says a report should contain. The scvi-tools version comes from `scvi.__version__`, which the script above already printed. Add the Python version you are running. Paste the full error traceback, meaning the complete chain of calls Python shows when it fails, rather than only its last line. Finally, write a minimal reproducible example, the smallest piece of code that still triggers the error.

Third, choose where to look or ask. The guide names four resources. The documentation is at https://docs.scvi-tools.org/ and the tutorials are at https://docs.scvi-tools.org/en/stable/tutorials/index.html. For reporting and discussion, it points to GitHub issues at https://github.com/scverse/scvi-tools/issues and to the Discourse forum at https://discourse.scverse.org/.